Support for Model Context Protocol (MCP) revision 2026-07-28 in Claude Code comes from a client runtime built on MCP TypeScript SDK 2.x. If you run Claude Code v2.1.323 or any later version, every connection to an MCP server goes through that one runtime, and Claude Code uses no other. Its name is the v2 client runtime.